A PE teacher wants a small app that uses AI to help plan her lessons, but she has never written a line of code and has no developer to ask. ChatAndBuild is aimed at people in her position. It is an AI-powered no-code app development platform, meaning that users create applications without programming. According to Anthropic's customer case study, people use ChatAndBuild to create sophisticated AI applications through natural language: they say what they want in ordinary words instead of writing code. No coding experience is required. The case study describes ChatAndBuild's users as everyday people ranging "from PE teachers to entrepreneurs," so a teacher with a lesson-planning idea falls within the audience it names. ChatAndBuild builds on the Claude Platform.